**Four misconceptions about adaptive thinking in Claude agents**

Adaptive thinking on Claude Platform means that Claude chooses whether to think on each request, and for how long. Developers who build tool-using agents often arrive with these assumptions.

**"If Claude thought on the first step, it will think on every step."** The decision starts over with every request. In a tool loop, where Claude calls a tool and then receives its result, thinking can come before the first call, after any result, or not at all. Code must accept responses that contain thinking blocks and responses that have none.

**"Setting effort to `max` forces a thinking block."** Effort is the main control and the one to set first, and each level changes how often and how deeply Claude thinks. None of them guarantees a thinking block. What `max` does is make Claude think the most readily and the most deeply, with `max_tokens` as the only cap on length. The `xhigh` level, meant for long exploration, makes thinking more ready and deeper than at `high`.

**"A response with no thinking means something broke."** Claude considers how complex the input is and whether reasoning would improve the answer. A factual question can come back with no thinking block, while a multistep problem gets a long one. One test at the default effort measured 0–6 thinking tokens for a capital-city question and 90–163 for a two-option pricing problem.

**"Uneven workloads are a poor match."** They are the intended match. Adaptive thinking suits traffic that mixes hard and routine requests, and agent work in which the need for reasoning changes from one step to the next.